**"Level 2" of an Agent Skill: what is it and when do I pay for it?**

Level 2 is the main body of `SKILL.md`, the Markdown instructions that accompany the YAML frontmatter. It holds the Skill's procedural knowledge: workflows, best practices and guidance.

You pay for it only when the Skill is triggered. That happens when a request matches the Skill's `description`, at which point Claude reads `SKILL.md` from the filesystem using bash and the content enters the context window. The token cost is under 5k tokens. In a conversation where no request matches, the body is never loaded, and the Skill occupies only its Level 1 metadata, the `name` and `description`, at roughly 100 tokens.